**On-call runbook: a thinking block was refused by the Claude API**

Scope: services using a preserved-thinking model, such as Opus 5.5 or Claude Fable 5.1, with the production setting `"error"`. A refusal is a 400 raised because a replayed `thinking` block no longer matches the conversation sent ahead of it.

**Step 1: rule out crossed sessions.** A failure classified as `kind=unrelated` / `pattern=foreign_prefix` means the block belongs to a different conversation. Nobody edited the prefix. Inspect how session keys are built and repair that code.

**Step 2: find where the prefix moved.** Logs should name compaction as the single boundary where the prefix (everything already sent) is permitted to change. A change at any unlabelled point is the edit to investigate.

**Step 3: look for gaps.** Compare the thinking blocks sent with those originally received. What remains must be one unbroken window: the oldest blocks dropped (after a compaction block, the oldest that follow it), the newest dropped, or both. Neighbouring blocks in a turn are treated as a unit. A hole in the middle or a changed order fails the block after the gap and all later ones.

**Step 4: unblock the conversation with a strip-and-retry.**

| History contains | Strip |
|---|---|
| `role: "system"` messages | all thinking blocks |
| two messages in a row with the same role | all thinking blocks |
| neither | the rejected block and every one after it |

**Step 5: save the result.** Record the strip in the session store. Later requests must send the stripped history and never the blocks that were refused.